While writing deployment files for a code-review bot, a developer pastes the model provider's secret into every container: the dashboard, the agent server, and each container that runs tests. He assumes that anything touching the agent needs to reach the model.

Self-hosted Claude Managed Agents, the option in which you host the agent service and sandboxes, needs that secret in one place only. It is called the inference credential, and the server holds it. The server (`cma-server`) runs the agent loop and calls your inference provider whenever the agent needs the model, and the inference credential authenticates those calls.

Applications don't need it, and neither do workers, the programs that run the agent's shell and file tools. The developer can remove it from the dashboard and the test containers. The dashboard uses the server API key, and workers that poll the server use an environment key.